No extra entry in `tools` is needed for Claude to run filtering code on the pages that it fetches. A developer who selects `web_fetch_20260209` or a newer web fetch version in a Messages API request might expect to declare somewhere for that code to run, but the API switches the required tool on by itself for the request. That tool is code execution, and the feature relying on it is dynamic filtering, available with Claude 4.6 and later models and Claude Mythos Preview (though not on Microsoft Foundry deployments hosted on Azure).